**Where do I turn off automatic credit top-ups for Claude Code?**

*Looking for the Claude Code setting that stops it from buying more API credits on its own. Can't find it.*

You won't find it in Claude Code, because auto-reload belongs to Claude Console. It's an optional, independent Console feature that adds API credits automatically when your balance runs low. Check its status in your Console Billing settings, and adjust it there if you want to avoid automatic credit purchases.

For a Pro, Max, or Ultra subscriber working in Claude Code, auto-reload comes into play only after you've chosen to use API credits. If you decline the API credit option when Claude Code offers it, auto-reload doesn't apply to that usage.